Two differences may show up in a declined Claude API response: the block that was cut off is absent from `content`, and a token to resume on another model can appear instead of the fallback credit token. (Fallback credit is what a self-written retry redeems to avoid a second cache write charge.) Both differences in a refusal, a safety classifier's decline, come from having Resumable Messages turned on.